**Managed Agents on Amazon Bedrock and elsewhere**

Managed Agents is a beta feature of Claude Platform offered on three platforms: the first-party Claude API, Claude Platform on AWS and Amazon Bedrock. The Bedrock version is not identical to the others, because it uses a different SDK client and has fewer features. Google Cloud Vertex AI and Microsoft Foundry do not support Managed Agents.